An elevator maintenance firm built a small script that scans its agent's sessions for failed tool calls and pages a technician. During an outage of the parts database, the script stayed quiet for minutes, then reported an error all at once.

That delay matches how Claude Managed Agents (beta) behaves on a self-hosted worker that wraps an MCP server and sets no timeout on its MCP client. While the call hangs, no error tool result exists for the script to find. One appears only when a backstop fires, and the backstop's outcome is an error tool result for that call. The wait is 325 seconds on a Python or Go worker (the worker's tool call limit) and about a minute on a TypeScript worker (the MCP SDK's default request timeout). To see the failure earlier, the developer sets a timeout on the MCP client.